Before a budget meeting, a CTO's assistant named Leon must show, for each model the developers used in Claude Code, how many tokens it consumed and roughly what it cost. The Claude API's Claude Code Usage Report (`GET /v1/organizations/usage_report/claude_code`, returning `BetaClaudeCodeUsageReport`) keeps both figures together. Every entry in a record's `model_breakdown` array has three fields:

```json
{
  "estimated_cost": {"amount": 186, "currency": "USD"},
  "model": "claude-opus-5-5",
  "tokens": {
    "cache_creation": 2340,
    "cache_read": 8790,
    "input": 45230,
    "output": 12450
  }
}
```

`model` names the AI model used. `estimated_cost` pairs an `amount` in minor currency units with a `currency` code, so this entry is $1.86. `tokens` holds the four token counts for that model. Leon builds one spreadsheet row from each entry and labels the cost column as an estimate.